**Q: Our company data lives in Databricks. What would hooking it up to Claude actually get me?**

The Databricks integration gives Claude access to your organization's internal data through Unity Catalog. Once connected, Claude can do three kinds of work in your Databricks workspace. It can analyze your databases, run the custom business logic your team has built, and access unstructured documents.

Each kind of work maps to a Databricks component. Genie translates plain English questions into SQL queries against your data. Unity Catalog functions hold your organization's custom Python or SQL calculations. AI Search (formerly Vector Search) provides semantic search over your indexed documents and datasets. When you sign in with your own Databricks account, Claude is limited to the data and functions that your account has permission to use in Unity Catalog.